Having just rotated a token, a QA engineer named Femi writes a test that reads the reply and compares the saved token with the one he sent. The reply contains no token to compare.

The Claude API's beta Update a Credential endpoint (`POST /v1/vaults/{vault_id}/credentials/{credential_id}`) returns a `BetaManagedAgentsCredential` object, which represents the credential stored in the vault. Sensitive fields are never returned in responses. A 200 response for a static bearer credential looks like this, with the server URL and type in `auth` but no token:

```json
{
  "id": "vcrd_011CZkZEMt8gZan2iYPQfSkw",
  "archived_at": null,
  "auth": {
    "mcp_server_url": "https://example-server.modelcontextprotocol.io/sse",
    "type": "static_bearer"
  },
  "created_at": "2026-03-15T10:00:00Z",
  "metadata": {
    "environment": "production"
  },
  "type": "vault_credential",
  "updated_at": "2026-03-15T10:00:00Z",
  "vault_id": "vlt_011CZkZDLs7fYzm1hXNPeRjv",
  "display_name": "Example credential"
}
```

Femi's test can check non-sensitive fields such as `id`, `display_name` and `metadata` instead.